**A control that is `not_attested` but shows an attestation**

A manual control in the Claude Compliance API security posture results can be rated as unattested while still carrying an attestation object, as in this abridged entry:

```json
{
  "id": "oauth_conditional_access",
  "status": "not_attested",
  "rating": "not_attested",
  "attestation": { "state": "review_due" }
}
```

The result ignores the attestation, which remains visible only because its kind is one that the response displays; hidden kinds would give `null`. Automatic controls behave likewise, for instance while the checked value differs from the value at saving time. A `state` that is neither `in_force` nor `null` signals this condition: the attestation is not in effect.